**I'm new to health tech and curious where Epic's leadership sees AI agents helping. Is it mostly about doctors?**

Seth Hain, SVP of R&D at Epic, described a wider group than doctors. Speaking at Anthropic's "The Briefing: Enterprise Agents," he said there is "an immediate opportunity for agentic AI to help every patient, clinician, and health system operator." His examples covered each of them. Patients could get their medical questions answered in MyChart, Epic's product for lab results, scheduling and messaging doctors. Clinicians could get insights at the point of care based on the conversation in the exam room. The back office could see increased automation. Hain said all of this would run on the same integrated platform.